**Which key do I need to list Plugin shares?**

*I'm new to the admin side of Claude Enterprise. What kind of credential does the call that lists a Plugin's shares take?*

List Plugin Shares (`GET /v1/organizations/plugins/{plugin_id}/shares`) in the Claude Plugins API accepts two kinds of key:

- An Admin API key that has either the `read:plugins` scope or the `read:org_audit` scope.
- A Compliance Access Key that has the `read:compliance_org_data` scope.

One condition applies to the second option: `read:compliance_org_data` is accepted only while the Compliance API is enabled. With an Admin API key, one of the two scopes is enough, so a key that already carries `read:org_audit` doesn't also need `read:plugins`.